A music-mastering service added progress reporting to its slow audio tool. Now even successful jobs are rejected, and the request log shows both `status` and `is_error: false` on each tool answer.

Async tools in the Claude Messages API don't allow both fields on one `tool_result` block. The 400 error reads `` `status` and `is_error` cannot be sent together ``, and `is_error: false` counts just as `true` does. Keep `status` and remove `is_error`. A job that failed is reported with `status` set to `"failed"`:

```json
{"type": "tool_result", "tool_use_id": "<id of the call>", "status": "failed", "content": [{"type": "text", "text": "Source file is corrupt"}]}
```

If the field comes from an SDK helper that sets `is_error` for you, build the `tool_result` block yourself without the helper. A failed result also needs non-empty, text-only `content`.